**Memo to a new teammate: how we choose and shape thinking-preservation work**

Welcome. You are inheriting a harness that talks to Claude Sonnet 5.5 over the Claude API. That model has preserved thinking, so any change to already-sent `system`, `tools` or messages invalidates every `thinking` block after the change. Three habits govern the repair backlog.

**We rank by turns of reasoning lost.** Timing matters as much as frequency, because a conversation that breaks early loses more thinking blocks than one that breaks late. A cause that breaks every conversation at turn 2 goes ahead of one that breaks a tenth of them at turn 30. To score a cause, open the per-conversation summary from the replay probe, the tool that re-sends recorded conversations. It gives two values for each conversation: the first-break diagnosis, which carries the pattern of the edit, and `distinct_dropped_blocks`. Select the conversations whose first-break diagnosis carried the pattern and add up their `distinct_dropped_blocks`. The largest sum is your next task.

**We treat the transcript as the source of truth.** Whatever the model must learn later is added at the tail of the conversation and never written into the head. If an edit to earlier history is accidental, delete the code that makes it. If it is deliberate, rewrite it in append-only form, in the same shapes Anthropic's own agent products use. When the working directory changes, for instance, we leave the stored system prompt alone and append a message such as "Primary working directory: /repo/worktrees/x (was /repo)".

**We ship one cause per diff.** Bundling looks faster, but a single-cause diff reverts cleanly, and whatever the measurements show afterward can be attributed to that one change.